**Which variable points Claude Code at a different endpoint?**

*Need requests to go to another address. Is that part of the `model` setting?*

No, the destination has its own variable. In Claude Code, `ANTHROPIC_BASE_URL` is the environment variable that changes where requests are sent. The `model` setting does a different job: it holds a model alias such as `opus`, or a model name in the format your provider expects. If your aim is to route Claude through an LLM gateway, the Claude Code guidance on LLM gateways covers that setup. To confirm which model a session is on afterward, run `/status` inside it.